# Four TypeScript constructors and what each one does

Small differences in the options object change how the beta browser toolset in the Claude TypeScript SDK behaves. In each case `MyBrowser` is a driver class, `urlPolicy` checks `navigate` URLs, and `makeConfirm()` returns an approval callable.

**A. Defaults.**

```typescript
new MyBrowser(backend, { urlPolicy });
```

`javascript_exec` and `file_upload` stay off. No `confirm` is supplied, so nothing is asked before calls run.

**B. A gated member with no callable.**

```typescript
new MyBrowser(backend, { configs: { javascript_exec: { enabled: true } }, urlPolicy });
```

The constructor raises a configuration error. Enabling `file_upload` alone fails the same way.

**C. `null` in place of the callable.**

```typescript
new MyBrowser(backend, {
  configs: { javascript_exec: { enabled: true } },
  confirm: null,
  urlPolicy
});
```

No configuration error is raised, but the toolset cannot act. The SDK refuses each call to any member, so `left_click` and `navigate` are refused along with the gated member.

**D. Both members with a callable.**

```typescript
new MyBrowser(backend, {
  configs: { javascript_exec: { enabled: true }, file_upload: { enabled: true } },
  confirm: makeConfirm(),
  urlPolicy
});
```

This is the form that enables the gated members, on a driver that implements them. The SDK calls `confirm` before every call that is about to run, gated or not, and the callable can decide in code or ask a person.

Form D has two further conditions. `file_upload` also requires a `filePolicy`. And `javascript_exec` lets a script transmit the page's content to any address within the browser's reach, so it belongs in `configs` only after egress rules confine outbound connections to the hosts the task needs. Without such rules, leave that member off.